"Link your Claude organization" names the button that belongs to Linked billing, the Claude Platform OAuth feature through which a customer approves an app and their Claude organization pays for its Claude API usage. Anthropic documents four things about this button: its HTML, its CSS, its colors and its logo. The approval itself happens on Anthropic's page at `auth.claude.com`, outside the developer's product. Linked billing is in beta as part of Claude Platform OAuth, a prerelease service whose endpoints, parameters and behavior can change and which might not suit production use.